The tools and code of a Claude Managed Agents session need somewhere to execute. When a developer does not want to supply that infrastructure, the work can run in a Linux container that is isolated and sits on Anthropic-managed infrastructure. Managed Agents calls these containers cloud sandboxes, and the operating system inside them is Linux.